# Questions and answers: expired claude.ai logins in Claude Code

**My message says `reached its time limit`. Is that related to `Login expired`?**

Yes. Starting with Claude Code v2.1.318, a saved claude.ai login that has reached its time limit is reported with the words `reached its time limit` in place of the usual expiry text. The change covers the message that points you to `/login` and the message shown in non-interactive mode (`claude -p`).

**What is the usual expiry text, and what triggers it?**

It reads `Login expired · Please run /login`, or sometimes `Login expired · Sign in again to continue`. It appears when Claude Code tries to renew the saved login and the OAuth service turns down the stored refresh token. Running `/login` signs you in again.

**Renewal failed, but I got "Your account is on hold". Why?**

Claude Code shows that error instead of `Login expired` when the reason for the failed renewal is that the account itself is suspended.

**How do I sign in again when the failure came from a `-p` command?**

Start Claude Code interactively in the same environment that the command runs in:

```bash
claude
```

Complete `/login` at the prompt, and afterwards rerun the original command.

**What if the job is automated and nobody can sign in interactively?**

There are two options. You can authenticate with the `ANTHROPIC_API_KEY` environment variable, or you can generate a long-lived token:

```bash
claude setup-token
```

Claude Code reads such a token from the `CLAUDE_CODE_OAUTH_TOKEN` environment variable.